Project grouping and project tag grouping in the Usage and Cost Analytics API are both in beta. They're available only to Claude Enterprise organizations that have access to project tags, the key-and-value labels placed on claude.ai projects. A Claude Console organization can't use either grouping and breaks down cost by workspace with the same API instead.